**Void-and-rerun rounds**

Heavy timeouts, far more retries than the baseline saw, or responses served by a mismatched model can make an eval score for a Claude-powered app unfit to sit beside the other rounds. The test is whether the error profile departs grossly from the baseline's. If it does, the round is discarded and run again instead of being compared. The `/claude-api hillclimb` loop keeps the per-round evidence for this decision in `errors.jsonl`.